Once the Ruby LSP plugin is enabled, Claude Code automatically gains Ruby code intelligence, and users can make requests in natural language. The plugin's Claude marketplace listing gives four examples: "go to the definition of this method," "what does this class do," "find all references to UserController," and "rename the Invoice module across the project." Using the plugin requires Ruby 3.0+ in the environment.